**`run_batch` takes `tool_input` without `**`**

`run_batch`, the Python handler for Claude's batch tool (a tool that invokes multiple other tools), is called differently from the other tools in the `run_tool` dispatcher. Those tools receive their input through the splat operator (`**`). `run_batch` gets `tool_input` directly because it needs to handle the raw input structure.

```python
elif tool_name == "batch_tool":
    return run_batch(tool_input)
```

The Claude Academy course "Claude with Amazon Bedrock" points out this difference when adding the case.